To protect a business owner who is about to quote a job, a summary of that job has to record what could go wrong, and a description of the work alone does not do so. Eight of the nine lines in the discovery summary used by Anthropic's proposal-builder skill, part of the Small Business plugin, describe the job itself. The remaining one captures information that is missing and would change the price. The skill's discovery extraction reference credits that line with protecting the owner, and its label is Gaps.